"She's a shift supervisor, obviously management, so can we skip the overtime question?" asks a Denver grocery operator's HR director about a salaried employee who is being let go.

The termination-review skill of the employment-legal plugin, in Anthropic's anthropics/claude-for-legal repository, says no. It tells Claude not to suppress the exempt misclassification flag because a title "looks managerial", since the whole premise of a misclassification claim is that titles lie. Exempt here means salaried with no overtime.

When the flag fires, Claude is to state the state's approximate exempt salary threshold, tagged `[model knowledge — verify]`, and route the matter before termination to the skill that runs the actual duties-and-salary test:

```
/employment-legal:wage-hour-qa
```

The threshold figure is approximate and marked for verification.